# How to work out why a task isn't completing in Auto mode

These steps are for administrators of Claude Desktop on third-party (3P) with an LLM gateway. They separate three unrelated causes: the model, the response stream, and the verdicts from the provider's Auto mode review.

1. **Confirm that the task is really in Auto mode.** `Auto isn’t available for this task. Switched to Manual.` says that Claude Code can't run Auto mode for it, for example because of an unsupported model. Have the user pick a model that supports Auto mode and then pick **Auto**.

2. **Look at scheduled tasks separately.** Because a scheduled task retains the mode stored with it, the drop to **Manual** recurs on every run for as long as the model doesn't support Auto mode.

3. **Note which message came first.** If the task displayed `API Error: Connection lost mid-response` first, the responses are being cut off before the review's verdicts reach the session. The equivalent sign in Code is `Connection problem` cards. Treat both as a streaming and timeout problem.

4. **Check for blocked actions.** Actions marked `Blocked`, followed by `Auto mode is unavailable` or `Auto mode’s safety check was unavailable`, indicate that the session can't read the verdicts. Go to the Auto mode check results in the diagnostic report and follow the guidance for `server_unrecognized_result`.

5. **Reproduce on one machine.** Testing Auto mode checks on a single device shows what happened to the provider's review.

Steps 3 and 4 are easy to confuse. Step 3 covers responses that end too early for verdicts to arrive, and step 4 covers verdicts that the session can't read.